After adding or removing an MCP connector, a user of the law-student plugin from Anthropic's claude-for-legal repository can refresh the record of what is connected without repeating the whole setup interview. Only the Part 0 availability check runs again, and only the profile's `## Available integrations` heading is updated, while the role and everything else stay as they were. The way to do this is to pass `--check-integrations` to `/law-student:cold-start-interview`.